`./bin/enable-multiagent.sh` is a script in Anthropic's Deal Desk workshop on Claude Managed Agents. It adds the roster of sub-agents to the coordinator agent, which moves the coordinator to v2.

```bash
./bin/enable-multiagent.sh
```

Sessions in the workshop always use the latest agent version, so new sessions created after the script has run get the sub-agent roster.